Paying to cache the same conversation a second time is a side effect of retrying a declined Claude request on another model. It happens because a prompt cache is tied to a single model, so the second model's cache must be written during the retry. Claude Platform offers a way to have the previously cached portion billed at the read price for caches rather than as a new write; that read price differs by model. The mechanism is called fallback credit, part of refusals and fallback pricing.